`depl_01xyz` is an example ID for a deployment in Claude Managed Agents (beta); deployment IDs begin with `depl_`. In the example object returned on creation, `status` is `"active"`, `paused_reason` is `null`, and `schedule` repeats the submitted `type`, `expression` and `timezone` next to `last_run_at` and `upcoming_runs_at` (the next fire times).

```json
{
  "id": "depl_01xyz",
  "status": "active",
  "paused_reason": null,
  "schedule": {
    "type": "cron",
    "expression": "0 20 * * 5",
    "timezone": "America/New_York",
    "last_run_at": null,
    "upcoming_runs_at": ["2026-05-09T00:00:00Z", "2026-05-16T00:00:00Z", "2026-05-23T00:00:00Z"]
  }
}
```